**Q: I keep seeing "one-shot" and "multi-shot" in discussions about prompting Claude. What do those terms mean?**

Both describe putting examples in your prompt. You give Claude sample input/output pairs: an input like the ones it will receive, together with the ideal response to that input. Claude uses the pairs as a guide for its own answers. One-shot prompting supplies a single pair, and multi-shot prompting supplies several.

In a prompt that asks Claude to label tweets as "Positive" or "Negative", one pair could be the tweet "Great game tonight!" with the answer "Positive". A second pair could be a sarcastic tweet with the answer "Negative". Providing examples this way is one of the most effective prompt engineering techniques you can use with Claude.